# Decision guide: will this skill or plugin be scanned?

Skill and plugin scanning, available on Claude Enterprise plans, looks for malicious content in skills and plugins when they are uploaded or edited. With the setting on, these questions show whether a given item gets the check.

**1. Does the organization use customer-managed encryption keys (CMEK), zero data retention (ZDR), or a HIPAA configuration?**
If so, scanning does not apply. Skills and plugins install without the added scan, and the remaining questions don't matter.

**2. Is the item an MCP server, or a skill shared through a connected MCP server?**
Neither is scanned. MCP servers are excluded at this time, and skills delivered through one are trusted on the same terms as other MCP tools.

**3. Was the item already in the organization before scanning was turned on?**
Then it has not been scanned, and it keeps working as before.

**4. Was the skill created with Claude?**
Such skills are scanned on every save. The exception is one saved before November 13, 2026, which goes on working unscanned. The next version you save of it is scanned.

**5. Is a member or owner uploading or editing a third-party item now?**
It is scanned. This holds for a standalone skill, for a plugin, and for the skills bundled inside a plugin. Hooks are included when they ship as part of a plugin.

An item that is scanned comes back with a pass, warn, or fail result. Since several categories above receive no scan, install skills and plugins only from sources you trust.